**Q: Which headers go on a Claude API call that approves a spend limit increase request? I'm porting it to our own HTTP client.**

A curl call to the beta Approve Spend Limit Increase Request endpoint, `POST /v1/organizations/spend_limit_increase_requests/{spend_limit_increase_request_id}/approve`, can be made with these three headers:

```bash
-H 'Content-Type: application/json' \
-H 'anthropic-version: 2026-10-21' \
-H "Authorization: Bearer $ANTHROPIC_API_KEY"
```

The `Authorization` header carries the API key as a bearer token. `Content-Type: application/json` matches the JSON body, which holds fields such as `amount` and `period`. The `anthropic-version` header, shown here with the value `2026-10-21`, is an optional string for this endpoint.